Ravi maintains the operations dashboard of a marketing platform and wants to flag clients on whom Anthropic has placed some limit that is still open. He also needs a plan for kinds of limits that his code does not know yet.

The beta User Profiles API models this as `BetaUserProfileEnforcementAction`: a limit that Anthropic has placed on the entity a user profile represents and not yet resolved. A user profile is the platform's record of one end customer. The `type` field tells the variants apart. The value `restriction` corresponds to `BetaUserProfileEnforcementActionRestriction`, and `ban` corresponds to `BetaUserProfileEnforcementActionBan`.

More types may be added, and a `type` that is not recognized should be read as `restriction`. Ravi's dashboard handles `ban` as its own case and shows both `restriction` and any unfamiliar value as a restriction.